Each release of `axt-verify`, the tool that verifies the Access Transparency log (beta), ships with its signing keys built in and never reads a key from the Compliance API. A release without the key in use therefore fails with exit status `1`, and the failure clears after you run the matching release. When a new key replaces the ECDSA key, upgrade on the switch date. Anthropic publishes the release carrying the new key that same day.